**Q: As far as I can tell, LlamaParse converts one file at a time and has no way to search a collection. Is that correct?**

No. LlamaParse, available as a plugin in the Claude marketplace, can also index documents and search across them. Its listing describes the search tools as filesystem-style and names four things they can do:

- locate relevant files
- grep for pattern matches, that is, look for text matching a pattern
- read a file in full
- run hybrid retrieval

With the plugin connected, Claude could first find which indexed files matter, then grep for a term, and then read a promising file from start to finish.